A half-formed idea can come back from Claude as a polished deck, a working prototype, a financial model or a draft to edit, according to Anthropic, which titles this use "Turn ideas into something real." Mining data, gathering information and first drafts fall under "Take tasks off your desk." Clarifying problems, uncovering insights, expanding logic, building on ideas and reaching work that a person couldn't get to before fall under "Extend what you can do." Together these are the three ways to give Claude more that appear on the Claude product overview page.